Lena builds a desktop Model Context Protocol (MCP) client. A connected server has asked her app to send the user to an outside sign-in page, and she has started writing code to capture a new token afterwards and replace the one her app holds.

She can delete that code. The request is URL mode elicitation, where a server directs the user to an external URL for a sensitive interaction that bypasses the client. As designed in MCP proposal SEP-1036 (2025-07-22), the MCP client's bearer token remains unchanged. The client's only responsibility is to give the user context about the elicitation URL that the server wants them to open. The request's `message` parameter, a human-readable explanation of why the interaction is needed, helps with that. Since SEP-1036 does not reflect protocol changes after finalization, Lena confirms client duties in the current MCP specification.